The Executive Summary is the first section that the `strategic-brief` slash command requests in Anthropic's claude-cookbooks chief of staff agent, an example built with the Claude Agent SDK. It has two required items: a key recommendation of 1–2 sentences, and the impact on critical metrics. The prompt lists them this way:

```markdown
## Executive Summary
- Key recommendation (1-2 sentences)
- Critical metrics impact
```